`oauth.authorizationServer` is a setting in Claude Desktop on 3P for a remote MCP server entry in `managedMcpServers`, meaning one whose `transport` is `http` or `sse`. In the "Bring your own client" OAuth mode (`oauth.mode` set to `byo`), it holds a JSON array of strings, each one an issuer URL that the OAuth sign-in may use. Presets pre-fill the value, and anyone unsure of the right URL can ask the identity provider's admin.

```json
"oauth": {
  "mode": "byo",
  "clientId": "<client-id>",
  "authorizationServer": ["<issuer-url>"]
}
```